A school-bus routing assistant has a detour planner that ships with the product but is rarely needed, plus district-specific tools that only become known after a dispatcher names a district. Where should the deferral flag go for each?

With the Claude API beta `inline-tools-2026-09-15`, `defer_loading: true` has two valid homes. The detour planner is known at the first request, so it belongs in `tools` with the flag set and is shown later by reference. A district tool is added by value, through a `tool_addition` in an appended `role: "system"` message, and may carry the flag inside `definition`:

```json
{"type": "tool_definition",
 "definition": {
   "name": "district_closures",
   "description": "List road closures for the district.",
   "input_schema": {"type": "object", "properties": {}},
   "defer_loading": true
 }}
```

Keep at least one non-deferred tool in `tools`, and never put `cache_control` on a deferred definition.